A tracer provider and a destination are the two things a developer configures for Claude's OpenTelemetry tracing, and they live in different places. The tracer provider belongs to SDK tracing: it is registered in code after the Anthropic SDK is installed. The destination belongs to API tracing: it is added in the Claude Console or with the Admin API. Running both kinds of tracing means doing both setups. Claude Code can also set up the feature from this prompt:

```text
Set up OpenTelemetry tracing with the Claude API and Anthropic SDK
```